Chain 3, the morning-report chain of Anthropic's Claude for Manufacturing plugin, writes to no system of record: it reads data and produces a page. It is the only chain with no approval gate, the pause in which a person approves a change before it is applied, and that is precisely why it is the only one that may run unattended. The plugin's scheduling document says: "No other chain in this build should ever be scheduled."